**Letting Claude ask for background execution**

To give Claude a say in whether work runs in the background, add an input of your own to the custom tool, such as `run_in_background`, and have your loop act on it. This works because the choice is made per call by your application: no part of a tool's definition declares it async. You could instead treat all calls of a slow tool alike, or switch only after a few seconds pass without a finish. In each case, on a model that supports the Claude API's async tools, the mechanism is a running result, a first `tool_result` with `"status": "running"`.